**`claude-code.asc`, the Claude Code release signing key**

`claude-code.asc` is the public key for verifying Claude Code releases, published at a fixed URL. Import it, then display its fingerprint:

```bash
curl -fsSL https://downloads.claude.ai/keys/claude-code.asc | gpg --import
gpg --fingerprint security@anthropic.com
```

The output must include this fingerprint:

```text
31DD DE24 DDFA B679 F42D  7BD2 BAA9 29FF 1A7E CACE
```

Importing the key, downloading the release manifest and verifying its signature require a POSIX shell with `gpg` and `curl`. On Windows, run those steps in Git Bash or WSL.